**The 512 MiB archive limit on Claude Tag plugin marketplaces**

The archive limit for a GitHub repository registered as a Claude Tag plugin marketplace is 512 MiB. By default the whole repository downloads as one archive, first when the admin clicks **Create** to register it and again on every later sync. Because the limit measures that whole archive, a repository that exceeds it is rejected even when the plugins inside are small. A large monorepo is a typical case.